**Ctrl+X Ctrl+K in Claude Code**

Ctrl+X Ctrl+K is the Claude Code keyboard shortcut that stops all background agents. It acts on every background agent rather than on a single one. In Claude Code 2.1.290, released October 5, 2026, permission prompts raised by background agents were improved to display this shortcut, so it appeared on screen at the moment an agent asked for approval.